A robotics club mentor is writing a Java helper that answers students' questions about the team's firmware, which lives on GitHub. He has the address of GitHub's tool server but doesn't know where in the agent definition it belongs.

It goes in the agent's MCP server declaration. In Claude Managed Agents (beta), an MCP server is an outside server that provides tools, and the Anthropic Java SDK declares one with `addMcpServer` on `AgentCreateParams.builder()`, giving it a name and a URL:

```java
import com.anthropic.models.beta.agents.BetaManagedAgentsUrlMcpServerParams;

.addMcpServer(BetaManagedAgentsUrlMcpServerParams.builder()
    .name("github")
    .url("https://api.githubcopilot.com/mcp/")
    .build())
```

No token appears in this declaration; credentials for the URL go in a vault that the session attaches. The name `"github"` matters later, because the MCP toolset that gives the agent the server's tools refers to it through `mcpServerName("github")`.